**The Agent SDK quickstart and Hello World as first steps**

The Agent SDK quickstart and the Hello World project are the two recommended entry points for people who have not yet built anything with the Claude Agent SDK. Each one gets a minimal agent running. The quickstart is a guide for TypeScript or Python, and Hello World is a small TypeScript project in the `claude-agent-sdk-demos` repository. A newcomer picks one of them and works through it before moving on to a full application.